At Ravi's company, developers reach Claude through their cloud provider. A new hire has restarted Claude Code several times hoping that the command for carrying over her configuration will begin working, and it still reports that it isn't available.

Restarting won't change this. Claude Code enables `claude import` through a feature flag fetched from Anthropic, and it doesn't fetch feature flags in sessions that run through Amazon Bedrock, Google Cloud's Agent Platform, Microsoft Foundry, Claude Platform on AWS, or a Claude apps gateway. In those setups `claude import` stays unavailable and exits with code 1.

Ravi tells her to set up the configuration herself: add MCP servers with `claude mcp add`, and create the `CLAUDE.md` files, skills and commands, and subagents she wants to carry over.